The applied-changes list in a `/claude-api hillclimb` report shows the edits that are actually in the Claude-powered app's codebase once the eval loop has ended. Each entry carries the one-sentence "why" from its `change.md`, the file that records a round's change. That rationale has to be specific, because the report is what lets the user trust the diff enough to merge it. A line like "reworded the system prompt" does not explain why a change helps and is not enough.